A freelance translator named Marek keeps every client job in folders on his computer and wants Claude to work on those files where they sit. He has never installed anything from Anthropic and asks what he needs.

Claude Cowork in the Claude desktop app fits, because the desktop app is where Claude can work directly with files on a computer. Getting there takes three steps: download and install the Claude desktop app from claude.com/download, open it, and sign in.

One condition applies before he begins: Cowork setup calls for a paid Claude plan, so Marek should make sure the account he signs in with has one. If he wants a guided walkthrough, the Help Center article "Get started with Claude Cowork" covers setup step by step.